# Worked example: rolling back the Agent Proxy on Kubernetes, then closing access again

A platform team's Claude Code self-hosted runners can reach only the self-hosted Agent Proxy (public beta), because of the `claude-runner-egress` NetworkPolicy. The team needs to roll the proxy back, so some runners must reach the Anthropic API directly. They keep a file ready for this case and for runners that register directly.

**Reopening.** The file copies the `ipBlock` form of the egress policy and changes four values: the name, the pod selector, the CIDR and the egress port. `<api-range>` stands for the Anthropic API's IPv4 inbound range.

```yaml
apiVersion: networking.k8s.io/v1
kind: NetworkPolicy
metadata:
  name: claude-runner-direct-api
  namespace: claude-runners
spec:
  podSelector:
    matchLabels:
      direct-api: "true"
  policyTypes: [Ingress, Egress]
  ingress:
    - from:
        - namespaceSelector:
            matchLabels:
              kubernetes.io/metadata.name: <monitoring-namespace>
      ports:
        - port: 8080
          protocol: TCP
  egress:
    - to:
        - ipBlock:
            cidr: <api-range>
      ports:
        - port: 443
          protocol: TCP
```

Only the runners that need the access get the `direct-api: "true"` label and an `api.anthropic.com` entry in `hostAliases`. Those runners keep their `egress: agent-proxy` label. The team runs the egress check script and confirms `PASS` on each line. For as long as this policy stands, sessions on those runners can call the Anthropic API directly too.

**Closing.** Later, every covered runner registers through the proxy and passes the token check, which is the point at which access should close. The team deletes `claude-runner-direct-api`, then strips the `direct-api` label and the `api.anthropic.com` hosts entry from the pod template. Connections that were already open can survive the deletion, so they replace the runners that the policy covered. A final run of the egress check script, again with `PASS` on every line, confirms the closed rule.